A note-taking desktop app lets Claude export notebooks to disk. The developer learned that one setting makes large file contents stream without delay, tucked it in among the input properties, and is unsure that it belongs there.

In the Claude API, `eager_input_streaming` sits at the top level of the tool definition, next to `name`, `description` and `input_schema`, and outside the schema itself:

```json
{
  "name": "write_file",
  "description": "Write text to a file",
  "eager_input_streaming": true,
  "input_schema": {
    "type": "object",
    "properties": {
      "path": {"type": "string"},
      "contents": {"type": "string", "description": "Full file contents"}
    },
    "required": ["path", "contents"]
  }
}
```

Placed there, it turns off buffering for this user-defined tool on streamed requests; non-streaming requests ignore it. The API then no longer validates the input, so the app must check it against the schema before writing the file.